Displaying only the first text block of a cited reply can leave the user with nothing but a lead-in such as "Here's what I found about Acme Dashboard:". When `claude-opus-5-6` answers from developer-supplied `search_result` blocks on the Claude Messages API, the answer is spread over several text blocks in the assistant `content`, so they must be read in sequence. Lead-ins and headings arrive without references, alternating with blocks that state sourced facts. The sourced blocks are recognizable by a `citations` array containing `search_result_location` objects.